**Q: I've reviewed plenty of deal comps by hand. How does the pitch-deck skill in Anthropic's Pitch Agent plugin define valuation multiples when it checks them?**

The skill's reference file, `calculation-standards.md` in the anthropics/financial-services repository, covers two multiples. Both divide enterprise value (EV) by a financial metric, either revenue or EBITDA (earnings before interest, taxes, depreciation and amortization):

```
EV/Revenue Multiple = Enterprise Value ÷ Revenue
Implied EV = Revenue × Multiple

EV/EBITDA Multiple = Enterprise Value ÷ EBITDA
Implied EV = EBITDA × Multiple
```

The file's checklist warns about direction: a multiple must be calculated as EV ÷ metric, not reversed. Its example takes a claim of a $436m deal at a 9.7x revenue multiple on $45m of revenue. Dividing 436 by 45 gives 9.69, which rounds to 9.7x, so the claim passes.